An agent in a sandbox needs the new OAuth access token each time your back end refreshes a customer's Linked billing credential (Claude Platform OAuth, beta). Delivery has two halves. First, the back end passes the token to code inside the sandbox, and building that channel is your job. Second, that code, which runs under the agent's own user account, stores the token in a directory named `credentials` whose mode is `0700`. Here `config_dir` is the Python `Path` of the parent directory:

```python
(config_dir / "credentials").mkdir(mode=0o700, parents=True, exist_ok=True)
```